Anthropic's article "Building agents that reach production systems with MCP," published April 22, 2026, sorts the ways teams connect AI agents to external systems into three approaches: direct API calls, command-line interfaces (CLIs), and the Model Context Protocol (MCP). According to the article, each approach makes sense somewhere, depending on what a team is building. What separates them is whether a common layer sits between agents and the services they use, and how far that layer reaches.